`CMA_STORE__CREDENTIALS_ENCRYPTION_KEY` holds the newest encryption key when a self-hosted Claude Managed Agents server starts on a restored database after a key rotation. If you rotated the encryption key at some point after taking the backup, this variable alone is not enough. The server also needs the key that it had when the backup was taken, and that earlier key goes in `CMA_STORE__CREDENTIALS_ENCRYPTION_KEYS_RETIRING`. Set both values in the server's Secret or `.env` before you start the old release's server.